**Where to set up standing work for Claude in Slack**

To have Claude do standing work that posts to a particular Slack channel, go to that channel and set the work up there. Claude will carry it out with the connections an admin configured for that same channel. Claude Tag calls this kind of standing work a routine, and each routine is owned by its channel, which supplies both its destination and its tool access.